Rough notes from a meeting often have to become a list of action items and a set of follow-up emails. An agent that does this conversion can be built in the Agent SDK workshop (anthropics/agent-sdk-workshop) without a new tool, since the `knowledge` and `schedule` tool categories are already available. With `summarizer` and `writer` as sub-agents, that combination is the idea called Meeting debrief.